A construction estimating tool asks Claude Opus 4.8 to price renovations in which one change affects framing, wiring and labor at once. To keep spending down, the developer set the effort parameter, the control that trades intelligence against token spend, to `medium`. Estimators report that the results miss knock-on costs, and the developer has opened the prompt file to start adding reminders.

The order should be reversed. For hard workloads that show under-thinking at `medium` on Claude Opus 4.8, the first lever is to raise effort. `high` is the next level up and the minimum for most intelligence-sensitive use cases, so the renovation estimates should be rerun there first.

Prompting has its place afterward. If the developer needs finer control than the effort levels give, the option is to prompt for the thinking directly.